`access_token` is what a successful exchange of a SPIFFE JWT-SVID (a workload's signed token) returns under Anthropic's Workload Identity Federation, and its value begins with `sk-ant-oat01-`. A failed exchange can instead produce a `401` response of type `authentication_error` with the message `Authentication failed`. That response is opaque and gives no cause. The deny reason is shown in the Claude Console on the authentication history page, `platform.claude.com/keys/workload-identity?tab=history`.